**A colleague told me AWS is exempt from the computer use change in Claude Fable 5.2. We run on Claude Platform on AWS with `computer_20251124`. Can we leave it?**

No, the exemption is narrower than "AWS." Only Amazon Bedrock is excluded. On all other platforms, Claude Fable 5.2 rejects the earlier `computer_20251124` computer use tool with a 400 error. Claude Platform on AWS is a separate offering from Amazon Bedrock, so your requests fall under the rule, as do requests on the Claude API, Google Cloud and Microsoft Foundry.

The fix is to declare the computer use toolset, `computer_toolset_20260801`, instead of `computer_20251124`. Make that change together with your move from `claude-fable-5-1` to `claude-fable-5-2`, so the new model never receives the older tool.